**Reading a deployment budget: cents, not dollars**

A Claude Managed Agents budget that shows "50" means fifty cents, and one that shows "2500" means $25.00, because the figure counts minor currency units (cents, for USD). To keep float rounding from ever being applied, the figure is a string holding an integer in decimal, without leading zeros. In the Anthropic Terraform provider it appears as `amount` under `budget.limit.max_list_cost` on each item of the `anthropic_beta_deployments` data source.

```hcl
data "anthropic_beta_deployments" "all" {}

output "amounts" {
  value = [
    for d in data.anthropic_beta_deployments.all.items :
    d.budget.limit.max_list_cost.amount if d.budget != null
  ]
}
```